**Items to cross off a migration checklist**

Much of a legacy Claude usage integration can be left alone. Secrets don't need rotating for the move, since the existing credential works. Constants for token, cost, and pagination field names stay valid, as do the `[]` suffix on array parameters, the `anthropic-version` header, the names `starting_at` and `ending_at`, and the usage bucket values `1m`, `1h`, and `1d`. All of these carry over from the Usage and Cost API to the Usage and Cost Analytics API (beta), which does add a required `anthropic-beta` header.